**Non-interactive rewinds that fail for lack of checkpointing**

Passing `--rewind-files` to a bare `claude -p` command fails when nothing has turned file checkpointing on for that Claude Code run. A Claude Agent SDK session in Python or TypeScript fails the same way if it tries to restore files while its options leave checkpointing off, whether the session is new or resumed. Both are non-interactive rewinds without checkpointing enabled, and both report "File rewinding is not enabled".